For hours, Devraj has been pasting source files into one conversation with an AI model while refactoring a billing service. The help was solid all afternoon. Then a suggestion ignores a naming rule that he set at the start, and no error message ever appeared. He had expected quality to slip slowly enough for him to notice.

Claude Academy's AI Capabilities and Limitations course describes why that expectation fails. The context window, the fixed-size workspace that an AI model can attend to, has a limit that behaves like a cliff. Other model properties degrade gradually, but here things work until they don't. The failure mode is silent truncation, and the user won't always be warned. Devraj shouldn't wait for an alert. He can split long work into chunks, restate critical rules such as the naming convention, or start a fresh conversation with the essentials supplied.